**Q: I've been generating pages with Claude for a while, and I'd like to know which typeface it went with before I read through the CSS. How does the Cookbook's typography prompt handle that, and where do the fonts come from?**

The last line of the prompt covers both points. The typography-only prompt in the Claude Cookbook guide "Prompting for frontend aesthetics" (October 21, 2025), a block of font guidance added to the system prompt, ends with:

```text
Pick one distinctive font, use it decisively. Load from Google Fonts. State your choice before coding.
```

The intended design commits to one distinctive font and loads it from Google Fonts, and the reply names that font ahead of the code. In the guide's Python notebook, which streams from `claude-sonnet-5-5`, the full reply is displayed while only the HTML inside the code fence is saved.